**For support managers: doorbell or mailbox? How tickets reach Claude**

When engineers propose using Claude to sort support tickets by intent, they have to choose how tickets get to the routing service, the program that classifies each ticket and sends it on. An everyday comparison makes the two options easier to discuss.

**The doorbell.** In the push-based approach, the ticket system you use, Zendesk for example, rings the routing service by sending it a webhook event, which is an automated notification. That event is what starts the code; nothing is fetched on a schedule. A doorbell has to be reachable from the street, and in the same way this approach needs your team to expose a public endpoint. In return, it is more web-scalable than scheduled pulling, which matters if scale is a priority for your operation.

**The mailbox.** In the pull-based approach, the routing code walks out to check for the latest tickets on a set schedule. How often it checks is called the pull frequency, and it can go wrong either way. Checking too often might send unnecessary calls to the ticket system, like repeated trips to an empty mailbox. Checking too rarely might make routing overly slow, like letters left outside for days.

**What to ask your engineers**

- If they propose push-based routing: is web scalability the reason, and are we prepared to expose a public endpoint?
- If they propose pull-based routing: what frequency is planned, and how was it balanced between needless calls and slow routing?